**I've been assuming that after updating a skill in Terraform I also have to bump something on each agent that uses it. True?**

Not when the agent lists the skill without a version. With the Anthropic Terraform provider, an agent that names a skill in its `skills` argument and leaves out `version` uses the skill's latest version. On the skill side, each apply that changes a file in an `anthropic_skill` resource publishes a new version, and the `latest_version_id` attribute shows which one is newest. Editing a file and applying is therefore enough for those agents.

One caution applies to `SKILL.md`: changing its `name` replaces the skill and deletes all of its versions, rather than simply adding a version.